**X11/XCB libraries for the Zoom Meeting SDK on Ubuntu 22/23**

The Zoom Meeting SDK requires eight X11/XCB libraries on Ubuntu 22/23, according to the Meeting SDK Linux reference in the partner-built Zoom plugin (anthropics/knowledge-work-plugins). The reference installs them with apt-get after the build essentials, `build-essential` and `cmake`:

```bash
apt-get update
apt-get install -y build-essential cmake

apt-get install -y --no-install-recommends --no-install-suggests \
    libx11-xcb1 \
    libxcb-xfixes0 \
    libxcb-shape0 \
    libxcb-shm0 \
    libxcb-randr0 \
    libxcb-image0 \
    libxcb-keysyms1 \
    libxcb-xtest0
```